A ride-sharing company lets passengers leave written feedback on drivers in every country it serves. Its moderation pipeline translates each note into English before a classifier sees it, and every new market means another translation step or another model to maintain.

Claude removes the need for that structure. Its multilingual capabilities allow it to classify content in various languages without separate models or extensive translation processes, which streamlines content moderation for a global customer base. Traditional machine learning approaches typically require separate models or extensive translation for each supported language. Human moderation has its own version of the problem, because it requires hiring a workforce fluent in each language.

The company can have Claude assess feedback in the language it was written in. Before building, the team should create examples that should and should not be flagged, including challenging cases, and derive its moderation categories from them.